**`retry-after` on a Linked billing refresh**

The `retry-after` header from `auth.claude.com` gives the minimum wait before you resend a customer's refresh token in Linked billing (Claude Platform OAuth, beta). It applies to two responses that revoke nothing. One is a `429`; when it carries no `retry-after`, back off before resending. The other is a `503` refusal, which needs two marks: the `retry-after` header and `"type": "error"` at the top level of the body. A `503` missing either mark is handled as any other `5xx`, where the refresh might have worked.